# Trace: one turn across three streamed requests

This trace follows a client with no SDK that asks for a long field manual using Resumable Messages, the beta feature (header `resumption-2026-10-08`) in which the Claude API can pause a turn and hand back a resumption token. The client streams every request, as it would any long request, and builds each response from the stream events. The pause points are illustrative.

**Request 1.** The response reaches `max_tokens` inside its first block, which closes with `incomplete: true`. The client omits that block from `content`, which is now empty. With no complete block in the turn, `messages` isn't touched. The client stores token A.

**Request 2, sent with token A.** The first block finishes, and it contains everything produced in requests 1 and 2. A `text` block begins and closes with `incomplete: true`, so it is left out. The client creates one `assistant` message at the end of `messages`, puts the finished block in it, and stores token B.

**Request 3, sent with token B.** The `text` block completes with its output from both requests, and `stop_reason` is `end_turn`. The client adds the block to the same `assistant` message.

At no step did the client concatenate fragments from separate requests. A finished block always arrives with all of its output.

An SDK user reads the final message instead, which has the fields of a non-streamed response. There, an unfinished `text` block appears separately, in this shape:

```json
"incomplete_content": [{ "type": "incomplete_text", "text": "An ind", "citations": null }]
```

That field is informational, and none of its items may be copied into `messages`.